A board-game café is building a rules helper in Rust. The rulebook PDF has been sent to Claude Platform successfully, and the developer now holds the returned value. Her first attempt pasted the identifier into the text of the question, which is only a string in a sentence.

With the Files API in the Anthropic Rust SDK, an uploaded document is attached as its own content block, meaning one of the pieces that make up a message. `DocumentBlockParam::from_file_id(&file.id)` builds that block, where `file` is what `client.files().upload(...)` returned. Calling `.into()` converts it so it can sit in a list of content blocks beside text:

```rust
use anthropic::types::messages::{ContentBlockParam, DocumentBlockParam};

let file = client.files().upload(upload).await?;
let question = MessageParam::user([
    DocumentBlockParam::from_file_id(&file.id).into(),
    ContentBlockParam::text("How does scoring work in this game?"),
]);
```

This form is for documents such as PDFs; an uploaded image uses `ImageBlockParam::from_file_id`.